**Q: First week with the Compliance API. Why would I copy scheduled task transcripts out when I can just request them whenever I want?**

They may no longer be there when you ask. A scheduled task's user can delete it at any time, and that deletes the sessions that the task's runs started. From then on the remote session endpoints do not return those sessions, and the Compliance API has no way to recover the transcripts. You get no notice from the Activity Feed either, since it records neither the task deletion nor the session deletions.

Set up an export that runs on a regular schedule and saves the transcripts you must keep. For Claude Enterprise organizations, the remote session list is where cloud runs of Cowork scheduled tasks appear.